**What a version like `2.1.0-8713c5b11005` means in Claude Code**

A plugin version that ends in a 12-character suffix, such as `2.1.0-8713c5b11005`, is how Claude Code displays a tag-resolved dependency: a plugin whose version was chosen by matching a declared range against git tags. The part before the hyphen, `2.1.0`, is the version, and `8713c5b11005` is the commit suffix. An author who declared a range and wants to see which release it selected finds this value by running the following command in the shell:

```bash
claude plugin list
```